**Handoff memo: what the front-end team receives from our Claude endpoint**

To the developers building the assistant panel: this memo describes how replies from the Claude Messages API reach your code through the Claude TypeScript SDK.

**On our side.** The server opens a stream with `client.messages.stream({...})` and ends its handler with `return new Response(stream.toReadableStream())`. We have not designed a wire format, because the SDK relays the stream itself.

**On your side.** Import `MessageStream` from `@anthropic-ai/sdk/lib/MessageStream` and pass it the response body. The browser needs no API key for this.

```typescript
import { MessageStream } from "@anthropic-ai/sdk/lib/MessageStream";

const res = await fetch("/api/assistant");
const stream = MessageStream.fromReadableStream(res.body!);

let reply = "";
stream.on("text", (delta) => {
  reply += delta;
});

const message = await stream.finalMessage();
console.log(message.stop_reason);
```

The `text` listener receives each new piece of text, and `finalMessage()` resolves to the complete message.

**When you inspect raw events.** Two event types have similar names. `content_block_delta` carries incremental content, one token or chunk at a time. `message_delta` carries message-level updates, namely usage and `stop_reason`, the value that explains why generation ended. To learn why a reply ended, look in `message_delta`, not among the content deltas.

**Open decision for both teams.** A relay made with `toReadableStream()` forwards every event, with thinking and tool calls included, and your rebuilt stream receives whatever we forward. The internal debugging view can use the full relay. For the customer-facing panel we have to agree on whether users should see thinking and tool calls. If they should not, the server will send only the text.